**I'm registering an EKS cluster as a federation issuer for the Claude API. What goes in the `jwks` field?**

Use discovery mode. In Workload Identity Federation, the federation issuer record describes who signs your workload's identity tokens. An EKS cluster's OIDC issuer exposes a public JWKS endpoint (its set of signing keys), which is why `{"type": "discovery"}` is the right setting. A complete issuer definition looks like this:

```json
{
  "name": "prod-eks-uswest2",
  "issuer_url": "https://oidc.eks.us-west-2.amazonaws.com/id/6FA42E7BFDE8549CB...",
  "jwks": { "type": "discovery" }
}
```

Replace the example `issuer_url` with your own cluster's full issuer URL. These values apply whether you enter them in the Claude Console wizard or send them to the Admin API.